**New to the Claude Agent SDK. Is there a rule of thumb for choosing between the built-in Claude Code prompt and writing my own?**

Ask how closely your agent resembles Claude Code. The reference picture is a coding agent operating in a repository while a human watches the streaming output and steers the work.

A CLI or IDE-like coding tool that matches that picture, and for which Claude Code's defaults are what you want, should use the `claude_code` preset. The preset is the Claude Code CLI's system prompt, including tool guidance and safety rules. The further your product is from the picture, the more reason you have to write your own prompt. Distance usually shows up as a different surface, a different identity, a different permission model, or tasks that aren't coding.